Claude was the number one external agent that people wanted to use in Notion, according to Notion product manager Eric Liu. He set that demand against the company's stated aim: "We want Notion to be the best collaboration platform for agents and teams." A key part of that mission, he told Anthropic, is bringing the best agents to work natively in Notion, and he placed Claude at the top of that list.